**Q: I assumed the two boolean switches in `limited` networking also extend what web search can see. Am I mixing things up?**

You are. In a `limited` Claude Managed Agents (beta) cloud environment, neither `allow_package_managers` nor `allow_mcp_servers` adds any host for web search or web fetch. The first opens package manager hosts to code in the sandbox, and the second opens no host to sandbox code at all.

If `web_fetch` has to read a site, list that host in `allowed_hosts`, as a support agent's environment does with `help.example.com`. The web tools also have their own `allowed_domains` setting, and an allowlist on each tool is recommended.